`--unrestricted-paths` and `unrestricted_paths` look alike but have different status in self-hosted Claude Managed Agents, where a worker on your infrastructure executes tool calls. The flag is still listed among the options of the `ant` CLI worker, and its description is available from the help output:

```sh
ant beta:worker poll --help
```

The SDK option is no longer accepted: passing `unrestricted_paths` to the SDK helpers raises. SDK code should list the extra directories in `allowed_roots`, which extends the reach of the file tools beyond the working directory.